**Editing exercise: four draft audit remarks, rewritten**

Each pair shows a first draft from an audit of an eval (a graded set of test cases) for a Claude API application, followed by a better version.

*Draft:* "Some labels may be stale."
*Rewrite:* "Case 14's expected answer looks stale - the library changed its default in v3."
The draft leaves the eval's author with nothing to open or change. The rewrite identifies the case and the cause: an expected answer that was once right stopped being right when a dependency shipped a new version. A file, a function, a case ID or a transcript line is the evidence that makes a finding usable.

*Draft:* "Using only 25 cases is wrong."
*Rewrite:* "Something worth looking at is the set size. With 25 cases and 2 repetitions, the noise on the pass rate is about ±14 points, which could hide a smaller gain. You might consider more repetitions."
The author may have kept the set small because of a constraint, a deadline or a deliberate trade-off that the auditor cannot see. The rewrite therefore gives the observation, why it might matter and one concrete change, and the author decides.

*Draft:* a numbered list of every way the eval differs from an ideal one.
*Rewrite:* the handful of items that bear on the choice the team is making now. A complete inventory buries those items.

*Draft:* three weak concerns, added because the audit turned up nothing and an empty report felt thin.
*Rewrite:* "The checks found no problems." That is a valid audit result, and invented worries do not improve it.